Claude structured outputs is a stable feature that makes Claude's output follow a JSON schema. Its status is stable on each of seven platform options:

* Claude API
* Amazon Bedrock
* Amazon Bedrock (bedrock-runtime)
* Claude Platform on AWS
* Claude Models on Google Cloud (Anthropic managed)
* Claude Models on Google Cloud (Google managed)
* Microsoft Foundry

Supported models include `claude-opus-5-6`, `claude-sonnet-5-6`, `claude-haiku-5-5`, `claude-fable-5-2` and `claude-mythos-5-2`, along with earlier models such as `claude-opus-4-5-20251101` and `claude-haiku-4-5-20251001`.